**Why one question produced two calls**

While testing a packing helper for a travel site, Ravi asked "What should I wear in Austin today?" and saw two Claude API calls in his log. He suspected a retry bug.

Two calls is the expected count. His Python script is an agent loop that uses `claude-sonnet-5` with a `get_weather` tool, sending results back until Claude finishes. The model has no way to know the weather on its own, so it has to call the tool, read the result and then answer.

On turn one, the stop reason is `tool_use`. Claude requests `get_weather` for Austin, and his code returns the temperature and conditions, such as "Weather in Austin: 95F, sunny". On turn two, the stop reason is `end_turn`, and Claude recommends something light and breathable. The total is two API calls, one tool execution and one final answer.